**An old intermediate certificate looks suspect**

At a university, Aiko ran `openssl x509 -in corp-ca.pem -noout -text` on the campus intermediate certificate. The output lists an extended key usage without `TLS Web Server Authentication`. She must decide how to proceed with the update of Claude Desktop on 3P (third-party inference).

In version 19.28495.1 or later, the agent (the Claude Code engine that runs sessions) can refuse such a certificate, and the same holds when `CA:TRUE` is missing from the output. The procedure for either finding is:

1. Update one device first.
2. Start sessions there and watch for `INVALID_PURPOSE` failures.
3. If sessions fail that way, install a reissued certificate everywhere the old one is: on devices and on the proxy or gateway.
4. After that, remove the old copies.

Aiko keeps the order, so the replacement is installed before any old copy is deleted.